**`content_scan.reason` in the plugins API (Anthropic Java SDK)**

`content_scan.reason` became an enum in the plugins change of Anthropic Java SDK 3.22.0 (2026-12-14). Its values moved from kebab-case, with hyphens, to snake_case, with underscores: `credential-exposure` became `credential_exposure`. The change is silent for existing code, because a comparison against one of the old strings stops matching and raises no error.